At a property management firm, maintenance tickets live in a database and contractor schedules come from a separate API. Oluwaseun, the firm's only developer, exports both into a spreadsheet each week so that Claude can answer tenants' questions about repairs.

The weekly export can give way to tool use, which provides external system integration: it connects Claude to databases, APIs, and other services that Claude cannot access by default. The connection runs through the application. Oluwaseun sends a tenant's question with instructions on how to get ticket and schedule data. Claude asks for the specific information it needs, and his server runs the code that fetches it from the database or the API. Once his application sends the retrieved data back, Claude generates a complete response from the tenant's question and the fresh records.